**What prompt examples are useful for**

Examples in a Claude prompt, meaning sample inputs paired with ideal outputs, are particularly useful in three situations. They capture corner cases or edge scenarios. They define complex output formats, such as a specific JSON structure. They also show Claude exactly what "good" output looks like for the task at hand.